**Q: My customers rarely pay on the due date. Am I right that the Small Business plugin's cash-flow-snapshot skill shifts invoices later to reflect that, rather than assuming on-time payment?**

Yes. In the worked example of the cash-flow-snapshot skill in Anthropic's Small Business plugin, Step 3 produces adjusted inflow dates. Each invoice's expected receipt date is its due date plus that customer's historical mean payment lag, the average number of days the customer has paid late. With the sample data, Acme Corp's USD 8,400 invoice is due Apr 10, and its 18-day mean lag moves the receipt to Apr 28. Crestwood Inc's USD 6,000 invoice, due May 5 with a 12-day lag, moves to May 17.